An IT manager takes a screenshot of the account menu in Claude Desktop and plans to send it to leadership as evidence that the organization has moved to the newer setup, the one that includes cloud sessions.

The screenshot can't show that. Anthropic has two HIPAA configurations. The unified one, an organization setting on Claude Enterprise plans, includes chat, Claude Code (local mode), Cowork (local mode), unified Claude, Claude Code cloud sessions, scheduled tasks that run in the cloud, and Remote Control. The earlier one is for Claude Code (local mode) and Cowork (local mode). The **HIPAA configured** label is identical under both. To confirm the unified one, ask an Owner to look in **Organization settings > Data and privacy** for a **Unified HIPAA configuration** row with a check mark. A missing row isn't conclusive, so ask the Anthropic account team, or Anthropic Support without one.